**Reference: six rules for agent eval sets**

The playbook that Anthropic's forward deployed engineers (FDEs) use to take agents into production lists six rules for eval sets. They apply whichever data source a team uses. Several mention hillclimbing, the iterative refinement of an agent's instructions to raise its performance on a benchmark.

| Rule | What it requires |
|---|---|
| Freeze inputs as the agent sees them | No pre-cleaning or cherry-picking. Messy production data means messy eval data. |
| Match production proportions | Common paths, edge cases and known hard variants appear in roughly today's mix. |
| Keep the rationale, not just the label | A bare pass or fail shows the agent is wrong without context for a fix. |
| Version and lock the set | Hillclimb against a frozen version, and put new cases in the next one. |
| Keep a held-out set | Reserve cases that are not used for hillclimbing. |
| Agree on sensitive data handling | Settle this before any of the data moves. |

Locking has an exception. A case sometimes proves wrong and must be removed or corrected. The playbook tells teams to account for that change before comparing two agent runs, so that a difference in score reflects the agent's performance and not an altered eval set.

The held-out set addresses another distortion: repeated edits to prompts and skills can tune an agent to the eval set rather than the task. Teams check against the reserved cases before each release.

Preserving messiness also shapes the engineers' view of data sources. Beyond first prototypes they advise against depending on synthetic data, with which good eval quality is hard to reach. Historical data that has been sanitized and masked is, in their judgment, preferable because it keeps real structure and mess.